# Recipe: typography and tool rows for the Code tab

Goal: a JavaScript Claude Code mod (a plugin with code) that styles all five conversation parts in the Claude Desktop app's Code tab. It needs Claude Code v2.1.329 or later there.

```javascript
const style = {
  Text: { fontFamily: ['serif'], fontSize: 15, lineHeight: 22 },
  Heading: { fontFamily: ['sans'] },
  UserMessage: { backgroundColor: '#1d5fd1', color: '#ffffff', radius: [18, 18, 4, 18], padding: 12 },
  AssistantMessage: [
    { backgroundColor: '#e9e9ec', color: '#1c1c1f', padding: 12 },
    { fill: { gradient: { stops: ['#dbe8ff', '#c4d6f5'] } }, color: '#1c1c1f', padding: 12 },
  ],
  ToolUse: { fontFamily: ['code'], shadow: { x: 0, y: 2, blur: 8, color: 'rgba(0, 0, 0, 0.15)' } },
}

export function register(on) {
  on('session.start', async ($, e, next) => {
    try {
      await $.theme.set({ style })
    } catch (error) {
      $.ui.log(error.message)
    }
    return next(e)
  })
}
```

- **`Text`** supplies serif type for your messages and Claude's replies. `UserMessage` sets its own `color` for your messages, and `Text` applies only where a message key hasn't set the same property.
- **`Heading`** switches headings in replies to `sans`. Without it they would use the reply's font.
- **`AssistantMessage`** styles each text block in Claude's replies. Here it is a list, which may hold up to four objects. A message gets one, in no set order, and keeps it. The second object uses `fill`, which places a gradient or vector drawing behind the text.
- **`ToolUse`** gives tool call rows a shadow and `code`, the app's code font.

`fontFamily` holds exactly one of `sans`, `serif`, `mono`, `cursive`, or `code`, and other values are rejected. The remaining text properties are `color`, `fontSize`, `fontWeight`, `italic`, `letterSpacing`, and `lineHeight`. Sizes are numbers of points, and `ThemeStyle` in your build's types lists each value's format and range. A rejected style is reported in the transcript by `$.ui.log`.